**Q: Can someone show a minimal Python request with tool search? I can't tell whether the search tool needs its own schema.**

It needs none. In the Anthropic Python SDK, the entry for the Claude API's tool search tool (on-demand tool discovery, available on Claude 4.5 and later models) has just `type` and `name`. A deferred tool keeps its normal definition and adds `"defer_loading": True`, which holds it out of context until it's found. This request uses the Regex variant with `claude-opus-5-6`:

```python
client = anthropic.Anthropic()

response = client.messages.create(
    model="claude-opus-5-6",
    max_tokens=2048,
    messages=[{"role": "user", "content": "What is the weather in San Francisco?"}],
    tools=[
        {"type": "tool_search_tool_regex_20251119", "name": "tool_search_tool_regex"},
        {
            "name": "get_weather",
            "description": "Get the weather at a specific location",
            "input_schema": {
                "type": "object",
                "properties": {"location": {"type": "string"}},
                "required": ["location"],
            },
            "defer_loading": True,
        },
    ],
)
```